After a marina manager approves the agent's request to look up free berths, nothing comes back. The developer's handler sent the approval and stopped there.

The berth lookup is a custom tool in Claude Managed Agents (beta header `anthropic-beta: managed-agents-2026-04-01`), and allowing a custom tool call does not run it. An `agent.custom_tool_use` event with `"evaluated_permission": "ask"` needs two replies when approved, each sent in an `events` array POSTed to `/v1/sessions/$SESSION_ID/events`. The approval comes first:

```json
{ "type": "user.tool_confirmation", "tool_use_id": "sevt_abc123", "result": "allow" }
```

The marina's own code then performs the lookup and reports what it found:

```json
{
  "type": "user.custom_tool_result",
  "custom_tool_use_id": "sevt_abc123",
  "content": [{ "type": "text", "text": "Berths 14 and 22 are free." }]
}
```

The identifier field differs between the two: `tool_use_id` in the confirmation and `custom_tool_use_id` in the result.